**Which gem version knows which model**

Noor leads a team whose Rails app is pinned to version 1.67.0 of the Anthropic Ruby SDK. She wants to compare several newer Claude models and needs to know how far to move the pin so that the SDK includes them.

The models arrived over three releases in September 2026:

- 1.68.0 (2026-09-01) added support for `claude-fable-5-1` and `claude-mythos-5-1`.
- 1.73.0 (2026-09-22) added support for `claude-opus-5-5`.
- 1.74.0 (2026-09-28) added `claude-sonnet-5-5`.

If her comparison covers only `claude-fable-5-1` and `claude-mythos-5-1`, the step to 1.68.0 is enough. Including `claude-opus-5-5` points to 1.73.0. Since Noor wants all four, she moves to 1.74.0, the first of these releases to come after all four additions.